A solo practitioner cites a local order that looks right, but its text cannot be retrieved during a citation check. He would like it marked as fine so he can move on. The privilege-log-review skill, in the litigation-legal plugin of Anthropic's claude-for-legal repository, tells Claude otherwise: when the text of a cited authority is unavailable, Claude says "could not check" and never "confirmed."

The skill explains why. A false positive is worse than a "couldn't check", because it lets a bad cite through.

In the skill's coverage report, his local order is counted among the citations that "could not be retrieved — verify manually", apart from those that were confirmed. He then has to find the order and compare it with his proposition himself.